**How slack-gif-creator treats uploaded images**

The slack-gif-creator skill from Anthropic's anthropics/skills repository tells Claude to consider what a user wants when they upload an image for a Slack GIF. One possibility is direct use, signalled by requests like "animate this" or "split this into frames". The other is use as inspiration, signalled by something like "make something like this". The file is loaded with PIL and then used directly or kept as a reference for colors and style:

```python
from PIL import Image

uploaded = Image.open('file.png')
```